Step 4 of the Claude Code Migration Kit's process is where the compiler gets its turn, after being banned from the translation loop. A single survey-build script runs it once per round. The resulting error list arrives as a machine queue. The kit is Anthropic's starter kit for large-scale language migrations with Claude Code.